The severity table in the **Claude Code Review** check run lists the findings of Claude Code's Code Review, each with its file, line, and summary. It also covers findings whose inline comment GitHub rejected. That makes it a place to look when the check run's title says issues were found but the diff shows no inline review comments. To reach the table, open the pull request's **Checks** tab in GitHub and select **Claude Code Review**.